When the stream closes, a wine-cellar app in Java holds a complete Claude reply, already gathered by the SDK's `MessageAccumulator`. The developer then digs the text out and runs hand-written parsing code to build a `TastingNote` object.

That parsing code can go. With structured outputs, where Claude's response follows a JSON schema derived from a Java class, the Claude Java SDK has a conversion step for streamed replies. `MessageAccumulator.message(Class<T>)` takes the class and converts the accumulated `Message` into a `StructuredMessage`. The `StructuredMessage` deserializes the JSON into that class automatically.

For the wine app, whose class is shown here, the argument is `TastingNote.class`:

```java
static class TastingNote {
    public String wine;
    public List<String> aromas;
}
```

The call belongs after accumulation has finished, because the whole response must be present before its JSON is deserialized.